An agent that applies proven frameworks instead of reasoning from first principles gains in both accuracy and efficiency, Anthropic says of the hypothetical research agent in its single-agent example. That agent gets systematic literature review approaches from research methodology skills, pattern-finding frameworks from data correlation skills, and alignment with organizational priorities from business intelligence skills. These packages of specialized knowledge and workflows are called Skills, and the example is found in the guide "Building Effective AI Agents."